**Q: I ran my Agent Skill evals as subagents in Claude Code. I figure I'll pull the token counts and durations out of some log later, right?**

Don't count on that. In Claude Code, when a subagent task finishes, the task completion notification includes two values, `total_tokens` and `duration_ms`. They aren't persisted anywhere else, so save them immediately, as each run finishes. For skill evals, the place to put them is the run's `timing.json`:

```json
{
  "total_tokens": 84852,
  "duration_ms": 23332
}
```

Do this for the with-skill run and for the baseline run of every test case. Those numbers are what you use to compare the time and token cost of the skill against running without it.